# Questions and answers: paired hook events in Claude Code

Several Claude Code hook events come in pairs that surround one operation. The two halves do not always cover the same cases.

**Which events surround compaction?**
Compaction summarizes the conversation to free space when the context window fills. `PreCompact` fires ahead of it, and `PostCompact` fires once it has completed.

**Do the two model-switch events see the same switches?**
No. `PreModelSwitch` concerns a switch that the user or a client asked for: it fires before Claude Code applies the switch, and it can block it. `PostModelSwitch` fires after the session's model has changed, including changes Claude Code makes on its own. Restoring the model when you resume a session is one such change. A hook that records which model a session uses therefore belongs on `PostModelSwitch`.

**What is an elicitation, and when do its events fire?**
An elicitation is an MCP server's request for user input during a tool call. `Elicitation` fires when the server makes the request. `ElicitationResult` fires after the user has responded and before Claude Code sends the response back to the server.

**Is `WorktreeCreate` only a notice that a worktree appeared?**
It does more, because it replaces the default git behavior. The event fires as a worktree is being created through `--worktree`, through `isolation: "worktree"`, or for a background session.

**When does `WorktreeRemove` fire?**
It fires during removal of a worktree that a `WorktreeCreate` hook created.